# How to pin Claude Code models before a third-party rollout

Pinning means tying a Claude Code model alias (`fable`, `opus`, `sonnet` or `haiku`) to one specific model version. Do it before you roll out Claude Code on Amazon Bedrock, Google Cloud's Agent Platform, Microsoft Foundry, Claude Platform on AWS, or Claude Models on Google Cloud (Anthropic managed). The benefit is control over when your users move to a new model.

An unpinned alias resolves to a default model ID that is built into Claude Code for each provider. That default can trail the newest Anthropic release, and a user's account may not have the model enabled yet.

**1. Choose a version-specific ID.** Every value has to be a full model name or your provider's equivalent identifier.

**2. Set the Opus variable for your provider.**

```bash
# Amazon Bedrock
export ANTHROPIC_DEFAULT_OPUS_MODEL='us.anthropic.claude-opus-4-8'

# Google Cloud's Agent Platform or Microsoft Foundry
export ANTHROPIC_DEFAULT_OPUS_MODEL='claude-opus-4-8'
```

**3. Repeat the pattern for the other aliases.** `ANTHROPIC_DEFAULT_FABLE_MODEL` maps `fable`, `ANTHROPIC_DEFAULT_SONNET_MODEL` maps `sonnet`, and `ANTHROPIC_DEFAULT_HAIKU_MODEL` maps `haiku`.

**4. Pick the starting model separately.** The four variables above say what each alias means. To choose the model that sessions start on, set `ANTHROPIC_DEFAULT_MODEL`.

**5. Upgrade on your own schedule.** When you want users on a newer model version, change the IDs in the pinning variables and redeploy.